**Does the discussion prompt skill in Telegram Posts Skills - Automations.app only write for standalone groups? Our discussion is linked to a channel.**

Linked channel discussions are included. The telegram-group-discussion-prompt skill drafts four kinds of text: Telegram group discussion starters, community questions, openings for member Q&A, and prompts for linked channel discussions. Your setup falls under the last of these. Whichever kind you ask for, the plugin's Claude marketplace listing describes the goal as prompts that invite relevant voluntary participation, meaning members are invited to join in on something pertinent and take part by choice.